Suppose a support tool asks Claude to sort tickets into categories, and despite detailed instructions some replies are not valid JSON, drop a field or change a field's type. Schema violations like these, persisting after careful prompting, are a reason to send a schema with the request. The same approach suits pulling data out of images or text, producing reports with a fixed structure and shaping API responses. On Claude Platform, that approach is the structured outputs feature.